**How to lay out an indirect-method cash flow statement with the financial-statements skill's format**

The `financial-statements` skill in the finance plugin of Anthropic's knowledge-work-plugins repository provides a cash flow template built on the indirect method, which begins at net income and adjusts for non-cash items. Its notes on ASC 230 / IAS 7 describe that method as the most common. The permitted but rarely used direct method needs a supplemental indirect reconciliation. The template runs in this order.

1. Open operating activities with net income (loss).
2. Enter the reconciling adjustments: depreciation and amortization, stock-based compensation, amortization of debt issuance costs, deferred income taxes, loss (gain) on disposal of assets, impairment charges and other non-cash items.
3. Show changes in operating assets and liabilities, covering accounts receivable, inventory, prepaid expenses and other assets, accounts payable, accrued liabilities, deferred revenue and other liabilities.
4. Under investing activities, list purchases of property and equipment, purchases of investments, proceeds from sale or maturity of investments, acquisitions net of cash acquired, and other investing activities.
5. Under financing activities, list proceeds from issuance of debt, repayment of debt, proceeds from issuance of common stock, repurchases of common stock, dividends paid, payment of debt issuance costs, and other financing activities.
6. Add the effect of exchange rate changes on cash.
7. Finish with the net increase (decrease) in cash and cash equivalents, followed by the beginning-of-period and end-of-period balances.

Each of the three activity groups ends in its own "Net Cash Provided by (Used in)" subtotal. The skill does not provide financial advice, and it asks that qualified financial professionals review statements before reporting or filing.